# Welcome Note for a New Go Engineer: Our Rule on Thinking Blocks

You'll be working on the service that calls the Claude API from Go, so here is the background for one rule in our codebase.

We return Claude's thinking blocks with each request. Models with preserved thinking run a prefix check on them, which fails when `system`, `tools`, or an earlier message differs from what preceded the block originally. If we don't choose a behavior, the model receiving the request decides the outcome:

| Outcome with the setting unset | Models |
| --- | --- |
| 400 error | Claude Fable 5.2, Mythos 5.2, Mythos 5.1, Opus 5.6, Sonnet 5.6 |
| Possible 400 error | Claude Fable 5.1, Opus 5.5, Sonnet 5.5, Haiku 5.5 |

That table doesn't describe the Message Batches API. A batch item with the setting unset returns no error, and the API is free to drop the thinking blocks that failed.

The setting is `prefix_mismatch_behavior`, under `thinking.block_binding`, and it needs the beta header `thinking-binding-controls-2026-08-01`. In Go you'll see it as `PrefixMismatchBehavior`, the same spelling C# uses. Java and PHP code calls it `prefixMismatchBehavior`.

A service has three options:

1. Be append-only: return assistant turns untouched, fix `system` and `tools` once per conversation, and put updates in new messages at the end. Code like this doesn't cause failures.
2. Send `"error"` on every request, which turns each failure into a 400 error to catch.
3. Leave the setting unset and write two handlers, one that catches the 400 error and one that watches for failing thinking that reached Claude.

Our rule is option 1. Please check any change that touches conversation history against those three habits.